**List Code Artifacts (Compliance API)**

List Code Artifacts is an endpoint in the Apps group of Anthropic's Compliance API:

```
GET /v1/compliance/apps/code/artifacts
```

It lists Artifacts owned by organizations under the parent organization. The path includes the `code` segment, which sets it apart from the `/v1/compliance/apps/artifacts/{artifact_version_id}` paths that return metadata or content for a single artifact version.